The application login that a board-game publisher's developer normally uses isn't enough for tonight's recovery on Kubernetes. She asks the database team what access to request.

Restoring a self-hosted Claude Managed Agents backup on Kubernetes requires a database administrator login, which is used to create, rename, and delete databases. With it, she connects to the `postgres` database and creates the database that will receive the backup:

```sql
CREATE DATABASE <database>_restored OWNER <role>;
```

`<database>` and `<role>` come from the deployment's connection string in the server values file.

Right after the statement succeeds, she repeats any `CONNECT` restrictions or default privileges that the current database has. Otherwise any PostgreSQL role can connect to the new database and read its live session text.